**Decision guide: passing a Claude Science analysis to someone else**

Claude Science, which you turn on in Claude, gives you several ways to get results to another person. Choose by what that person needs.

**They want to read the findings.** Ask Claude for a report of the analysis. Its numbers are footnoted to their sources, and you can request it as a Word file.

**They are taking over the analysis.** Ask Claude to export it. The export holds a summary, the notebook, the package list, and the results. Your input data files are not included, so a colleague who needs them has to get them separately.

**You want results presented in viewers.** Ask for an interactive page with viewers for results such as protein structures, molecules, or tables. A request can be as short as: "Make a page that shows this structure and lets me click each binding site." On Team and Enterprise plans, interactive viewers need **Artifacts** on.

**They want to follow the whole conversation.** Share the chat. Teammates receive a view-only copy of the conversation up to that point. Messages you add later are left out until you click **Share** in the chat and then **Update**. A teammate who continues the shared chat keeps a copy of its messages and files.

**They need one figure or table.** Share that single result; the chat itself doesn't have to be shared.